**February 16, 2027: deadline for self-hosted runners**

Before February 16, 2027, operators of Claude Code self-hosted environments (public beta, Team and Enterprise plans) should bring their runners to the latest version, no older than v2.1.345. Runners where server-side checks are already enabled are not exempt. Start with a single runner in a test environment of its own, and confirm that any gateway or proxy lets the checks through. The reason for the date is auto mode, whose checks are shifting from Claude Code to the server.